The discovery extraction reference (`small-business/skills/proposal-builder/reference/discovery_extraction.md`) belongs to the proposal-builder skill in Anthropic's Small Business plugin, kept in the GitHub repository anthropics/knowledge-work-plugins. It covers how Claude turns discovery, meaning whatever a business owner captured about a customer's job, into input for a proposal. One input it names is scrappy notes, which are sometimes just four lines typed on a phone. The reference treats such notes as enough to start a proposal, and as better than the owner writing the proposal from scratch.